**We use the Anthropic API today but might move to Amazon Bedrock next year. I'm dreading reconfiguring Claude Code on every laptop. Is there a way around that?**

Yes, if Claude Code goes through the right kind of gateway, meaning a proxy your organization runs between Claude Code and the model provider. The provider behind it can be Anthropic's API or a cloud provider such as Amazon Bedrock, Google Cloud's Agent Platform or Microsoft Foundry. With Claude apps gateway, Anthropic's self-hosted gateway, you can switch providers and leave developer machines untouched. The same holds for a different gateway product, on the condition that it exposes a single Anthropic-format endpoint.